Logging Zoom events, or triggering an external workflow when one arrives, can be done by an app that never calls an API. No OAuth tokens are needed for that, and the app simply receives event notifications. Zoom Marketplace's type for this purpose is Webhook Only, which the Zoom plugin for Claude's App Types reference names as the best fit for those two uses.